For a pet-adoption site that drafts animal bios with Claude, a developer keeps a handwritten list of failure codes that deserve a second try. She wonders whether the list is complete, or needed at all.

The Anthropic Python SDK has its own list and acts on it by default, retrying up to two times. It covers:

- connection errors and timeouts
- 408 Request Timeout
- 409 Conflict
- 429 Too Many Requests
- 5xx server errors

The status code is not always the deciding factor. When a response includes an `x-should-retry` header, whose value is `true` or `false`, the SDK follows that header instead of the status. A 429 marked `false` is therefore not retried. Her handwritten list, which looks only at status codes, would miss that signal, so she can drop it and adjust the count with the `max_retries` option if needed.